**We're weighing a move from the Claude API to Amazon Bedrock. Would our `anthropic_access` events follow us there? Microsoft Foundry is the other candidate.**

Neither platform generates them. `anthropic_access` events come from Access Transparency, Anthropic's record of human access to your content by its personnel, delivered through the Compliance API Activity Feed.

Amazon Bedrock is a partner-operated platform that Access Transparency does not cover, so refer to Bedrock's own transparency controls. The same applies to Claude Models on Google Cloud (Google managed). On Microsoft Foundry, Access Transparency is not available. Similar names can mislead here: Claude Platform on AWS and Claude Models on Google Cloud (Anthropic managed) are different offerings, and both are covered.